Can an endpoint detection and response (EDR) agent on a Mac observe analysis code that runs in a local sandbox? For the macOS version of the Claude Science desktop app, it can, because the sandboxed processes are normal child processes and stay visible at the host level. Linux behaves differently, since a separate PID namespace keeps those processes from appearing as ordinary children of the app. The standalone app stopped being accessible on December 16, 2026 (Enterprise: January 8, 2027).